Looking up 20 employee expense records fits well inside one script run, so similar operations like these should be batched into one code execution when that is possible. If follow-up requests continue the same job, state carries over when they reuse the container from the earlier request. Both recommendations are performance optimizations for programmatic tool calling, where Claude writes code that invokes tools inside a code execution container on the Claude API (tool version `code_execution_20260120` or newer).